The config file for a university press group's labeling service has a single `key` entry. The group runs its journals, textbooks, and trade imprints as three Claude organizations linked under one parent organization, and the developer hopes that one credential will cover them all.

It won't. Requests for claude.ai project tags use an Admin API key, and each Claude organization linked under a parent organization needs its own Admin API key. The service needs three keys, one per linked organization.

In practice, the developer stores each project ID together with the organization that it belongs to, and the service picks that organization's key when it builds the request. Project tags are in beta, with the header `ce-project-tags-2026-10-09`.